A 24-hour quiet period on one machine is what you get after acknowledging a Claude Code auto mode notice that identified your gateway by name. The notice in question is the one stating that the session isn't eligible for uncharged classifier requests, and the key that acknowledges it is **Enter**. Whether or not a gateway was named, the current session won't display the notice a second time once you have pressed it.